**How to find out why Claude Desktop won't resume sessions on an SSH host**

Claude Desktop records whether a host qualifies for resuming saved sessions in its log. These steps apply to Linux and macOS hosts. The "device" is the computer that runs Claude Desktop, and the "host" is the machine that it reaches over SSH.

1. On the device, open `main.log` in the logs directory.
2. Search for the newest line that contains this text:

   ```text
   [SSH] Whether conversations on <host> may be resumed here:
   ```

   Versions before Claude Desktop 18.19841.0 write `[SSH] Whether Claude Code on <host> goes to Amazon Bedrock and is held to it:` instead.
3. Read the last word of the line. `bound` means that the host qualifies.
4. For any of the words below, check the setup that it names.

Provider setup on the host:

- `other_provider`: Claude Code on the host names a provider other than Amazon Bedrock. If the host has a launcher, which Claude Code is started through, this result covers Claude Code as the launcher starts it.
- `wider_list_in_force`: the `allowedProviders` list in the host's managed settings holds more than `bedrock` and `mantle`.
- `no_list_in_force`: no provider list applies on the host. Either its managed settings have neither `"parentSettingsBehavior": "merge"` nor an `allowedProviders` list, or a launcher doesn't pass on every option.

Setup on the device and its credential:

- `install_lacks_bedrock`: the device isn't set up to send requests straight to Amazon Bedrock.
- `preinstalled`: `sshHostProgramsPreinstalled` is on for the device.
- `credential_stays_here`: the credential kind doesn't work on a remote host, and the host's managed settings name no launcher.